**My Claude Tag token has `nbf` earlier than `iat`. Is that a bug? I also assumed these lasted an hour.**

It isn't a bug, and the lifetime is much shorter than an hour. A Claude Tag identity token for Federated agent access could carry these times, each in seconds since the Unix epoch:

```json
{
  "iat": 1756600000,
  "nbf": 1756599985,
  "exp": 1756600600
}
```

The not-before time, `nbf`, sits 15 seconds ahead of the issue time, `iat`. That offset is current behavior and may change, so avoid hard-coding it; JWT libraries check `nbf` automatically. The expiry, `exp`, comes 600 seconds after `iat`, which gives the token 10 minutes.